**Building an event-creation tool for Claude in Python: it needs a list of invitees and a nested repeat rule. How would that look as a function?**

For the tool runner in the Python SDK's `beta` namespace, write it as a `@beta_tool` function, which gets its input schema from the signature:

```python
import json

from anthropic import beta_tool


@beta_tool
def create_calendar_event(
    title: str,
    start: str,
    end: str,
    attendees: list[str] | None = None,
    recurrence: dict | None = None,
) -> str:
    """Create a calendar event with attendees and optional recurrence.

    Args:
        title: Event title.
        start: Start time in ISO 8601 format.
        end: End time in ISO 8601 format.
        attendees: Email addresses to invite.
        recurrence: Dict with 'frequency' (daily, weekly, monthly) and 'count'.
    """
    return json.dumps({"event_id": "evt_123", "status": "created", "title": title})
```

The invitees are `list[str] | None` and the repeat rule is `dict | None`, both defaulting to `None`, while `title`, `start` and `end` have no defaults. The docstring opens with one descriptive line and lists every parameter under `Args:`. The function returns a JSON string built with `json.dumps`.